SEP-2260 is a Standards Track proposal for the Model Context Protocol (MCP), created 2026-02-16 and now in Final status. One of its edits tightened the Streamable HTTP transport rule for an SSE (Server-Sent Events) stream that a server opens in reply to a client's POST. The server MAY still send JSON-RPC requests and notifications ahead of the JSON-RPC response. Those earlier messages, however, MUST relate to the client request that started the stream, where the 2025-11-25 wording said only SHOULD. The proposal is kept as a historical record, so the current MCP specification holds the authoritative requirements.